**At what point do I need to pull in someone with Owner rights? I'd like to book their time for our tunnel's CA rotation.**

If you supplied your own certificate authority (CA) and key to a Claude Enterprise MCP tunnel, you need an Owner (Owner or Primary Owner) early. Three steps come before you issue any server certificate from the new CA:

1. Print the old CA's fingerprint and record it.
2. Create the new CA.
3. With an Owner, add the new CA to the tunnel.

Issuing and checking the certificate follow. The tool-call test comes after that, and only when every install serves the new certificate. Book the Owner a second time for the end, since they revoke the old CA by its recorded fingerprint once the test passes. Check beforehand that the tunnel has room under its limit of two CAs.